One function at a city parking app does double duty: it sorts live driver complaints and it scores a test set. The developer can't decide what it should do when Claude declines a ticket, because stopping suits the live queue and ruins the test run.

Anthropic's ticket routing example for the Claude API splits the two cases. A declined request comes back with `stop_reason` set to `"refusal"`, and such a response has no complete text to parse. The deployed Python SDK classifier, which calls `claude-haiku-5-5`, therefore raises an error. The evaluation version counts the ticket as a wrong classification, so a single refusal doesn't halt the run.

```python
# Deployed classifier (message is the result of client.messages.create)
if message.stop_reason == "refusal":
    raise RuntimeError("Claude declined to classify this ticket.")

# Evaluation version: returns summary, intent, correct, usage
usage = message.usage
if message.stop_reason == "refusal":
    return "", "", False, usage
```